**A model switch returns 200**

Moving a Claude API conversation that contains `thinking` blocks up to a newer model succeeds with status 200. So does moving it down to an older one, leaving a model and coming back, or downgrading while also editing the history. These results describe API behavior as of 2026-09-03, seen with `claude-opus-5`, `claude-opus-5-5`, `claude-fable-5` and `claude-fable-5-1`. The outcome is the same whichever mode governs prefix mismatches (changes to the conversation before a block): the switch succeeds with `prefix_mismatch_behavior` set to `"error"` or to `"drop_block"`.